Players in a text-adventure game can find a fishing rod at any point, and the narrator should be able to use it from then on. The developer didn't know about this action when the session began, because users create the items.

On the Claude API, the beta `inline-tools-2026-09-15` lets a tool be defined inside the conversation. Append a `role: "system"` message with a `tool_addition` block, and put the full `tools` entry (name, description, `input_schema`) in `definition`:

```json
{
  "role": "system",
  "content": [{
    "type": "tool_addition",
    "tool": {
      "type": "tool_definition",
      "definition": {
        "name": "cast_line",
        "description": "Fish at a named body of water.",
        "input_schema": {
          "type": "object",
          "properties": {"spot": {"type": "string"}}
        }
      }
    }
  }]
}
```

The `tools` array itself is left as the first request sent it. The same form works later if `cast_line` needs a new description or schema: send another `tool_addition` under the same name with the changed definition.